Uploading a file for video management in Zoom takes a POST request to `/video_management/files`, under the base URL `https://api.zoom.us/v2`. Of the five tags in the Zoom Video Management API, the files tag is the smallest, holding this one operation and no other. The endpoint inventory in the partner-built Zoom plugin for Claude gives its operation ID as `uploadVODtFile`.